How a stock has performed over the past year is summarized in the LSEG Financial Analytics Plugin's equity research snapshot by four computed figures: YTD (year-to-date) return, one-year return, 52-week range and beta. They are worked out in the fourth step of the `/research-equity` command, titled "Assess Price Performance". That step obtains one year of price history by calling the LSEG tool `qa_historical_equity_price`.